**Q: A teammate says "Hosted on Azure" is the default in Microsoft Foundry, so it must do everything and work for everyone. True for Claude Sonnet 5.6?**

Only the first part holds. **Hosted on Azure** is the default hosting option, and it comes with two limits: some features aren't supported on it, and some Azure subscriptions can't use it at all.

The hosting option is the setting that determines where Microsoft Foundry processes your prompts. You pick it at deployment, by deploying Claude Sonnet 5.6 with **Custom settings**. Before choosing, compare the features your application needs against what **Hosted on Azure** leaves out, and confirm that your subscription has access to it. The model ID on Microsoft Foundry is `claude-sonnet-5-6`, the same string as on the Claude API.